A small software team has a working agent written with the OpenAI Agents SDK, and its lead, Daniel, has been asked to move it to Claude. He knows what his tools, safety checks, saved conversations and agent-to-agent transfers look like today, but he does not know what each one becomes on the other side.

The Claude Cookbook recipe "Migrating from the OpenAI Agents SDK", dated March 2026, addresses this move. It ports an OpenAI Agents SDK app to the Claude Agent SDK and maps each primitive, meaning each basic building block, across: tools, guardrails, sessions, and handoffs. All four are followed through a single example, an expense-approval agent. Daniel can read it at platform.claude.com/cookbook, see how each primitive is handled in the expense agent, and apply the same mapping to the matching parts of his own app.